# Reading the `/effective` endpoint of a Claude apps gateway

A Claude apps gateway with an `admin:` block in `gateway.yaml` serves an admin API for spend limits. One of its endpoints, `GET /v1/organizations/spend_limits/effective`, reports where each developer stands against their cap. The response follows Anthropic's `SpendSummary` schema. A row describes one principal for one period, and it holds the resolved cap, the spend so far in that period, and an `actor` object.

The gateway fills this schema in its own way. `user_id` is the OpenID Connect (OIDC) `sub`, the stable user ID that your identity provider (IdP) assigns. Each row also has a `groups` array with the IdP groups last seen for that principal.

The gateway keeps no user directory. What it knows about a person's identity comes from that person's own session JWT, recorded as last-seen values, so `actor.name` and `actor.email_address` are `null` until the principal sends a first inference request through the gateway. The gateway also can't enumerate all members of the organization, so a call without a `user_ids[]` filter lists the principals that have recorded spend.

Three query parameters narrow the rows:

| Parameter | Effect |
| - | - |
| `user_ids[]` | Repeatable. Selects principals by OIDC `sub`. |
| `period[]` | Repeatable. Selects `daily`, `weekly`, or `monthly` rows. |
| `q` | Case-insensitive substring match over the OIDC `sub`, last-seen email, and last-seen display name. |

Values passed in `q=` and `user_ids[]=` are part of the GET query string, so a proxy or load balancer in front of the gateway captures them in its access logs.